**Q: Suppose something goes wrong and the original model does get changed during a run. I assume Claude for Manufacturing rolls it back automatically?**

It does not. Step 7 of the procedure in `adapt-prior-model.md` is a read-only check that the prior model's version number still equals the one recorded at step 1, when the model was first read. If the number moved, Claude is told to stop and tell the user at once, naming the model and both version numbers. Restoring an earlier version is left to the user: the file calls it "the user's call, made in Fusion, never this skill's."